Before adding anything new to Claude, Ilse, a freelance translator who travels often to visit clients, likes to know exactly which actions an add-on brings with it. She is looking at a flight search option and asks how many tools it comes with and what they are called.

The Kiwi.com connector for Claude provides two tools, and its Claude marketplace listing names them under the heading "Tools":

- `search-flight`
- `feedback-to-devs`

That is the whole list. The connector's stated purpose is to bring flight search directly into Claude, with support for one-way and round-trip journeys, flexible dates, multiple passengers and all cabin classes. Ilse now knows the two names to expect from Kiwi.com, `search-flight` and `feedback-to-devs`, and that the connector works with Claude and Claude Desktop.